**Producing an MDM file for a Mantle rollout**

Rolling out Claude Desktop on 3P (third-party inference) with Amazon Bedrock Mantle ends with a file deployed through MDM: `.mobileconfig` on macOS, `.reg` on Windows. Clicking **Export** creates it. Before exporting, the administrator chooses **Bedrock Mantle** as the **Inference provider** in the **Connection** section, completes the connection fields in the credentials card, and enters one or more **Model list** entries under **Models**. All of this happens on an evaluation device, in the in-app configuration window found at **Developer > Configure Third-Party Inference…**.